A security analyst named Tomás keeps a dashboard of scan verdicts for his company's claude.ai plugins. He added a cache of the last good result, fearing the verdict would vanish whenever a version was scanned again.

The Plugins API, available to Claude Enterprise organizations only, already covers that case. In a Plugin object, `content_scan` reports the content scan of the served version, which is the version claude.ai gives to members. Once a scan of that version has completed, `content_scan` describes the newest completed scan, even while a later scan is running. A rescan therefore doesn't blank the earlier result.

There is one exception his dashboard must handle. While the scan outcome cannot be read, `content_scan.status` is `errored` instead, so a tile that showed `completed` can show `errored` while the result is unreadable.